**Message threads (beta) and context management options**

Message threads, a beta feature that stops conversation resending while a thread lasts, restrict how context can be reduced:

- Compaction on demand is not supported.
- Most context editing is not supported.
- One form of threshold compaction, meaning compaction at a token threshold, is accepted on the Claude API, Claude Platform on AWS, and Claude in Microsoft Foundry.